# Decision Guide: Choosing an Option at the Protocol Completion Menu

Users of the clinical-trial-protocol-skill (anthropics/life-sciences repository), which drafts clinical trial protocols for devices or drugs, reach a decision point in Full Protocol mode once Step 4 succeeds. The workflow stops and waits for a selection. Claude is told to show the Protocol Completion Menu exactly as written and not to improvise or add alternative options. The menu reports the study design, sample size, primary endpoint and study duration, and it names the draft file `waypoints/02_protocol_draft.md` with its size in KB.

By this point Steps 2 to 4 have written markdown waypoints, which are saved files that people can read and edit directly:

- `02_protocol_foundation.md`, sections 1-6, from Step 2
- `03_protocol_intervention.md`, sections 7-8, from Step 3
- `04_protocol_operations.md`, sections 9-12, from Step 4
- `02_protocol_draft.md`, the concatenated draft, also from Step 4

The separate section files are kept so that regeneration is easier.

**To read the draft now, pick option 1, "Review Protocol in Artifact".** The skill pauses so that you can open the section files, and it waits for further instruction.

**To finish the document, pick option 2, "Concatenate Final Protocol (Step 5)".** Step 5 runs from `references/05-concatenate-protocol.md` and joins all section files into the final deliverable, the complete protocol markdown file `waypoints/protocol_complete.md`. The Final Summary, the workflow's completion message, follows.

**To stop for now, pick option 3, "Exit and Review Later".** The skill exits after displaying: "✓ Protocol sections saved. You can resume with Step 5 anytime to concatenate."

Of the three choices, option 2 is the one that leads straight to `waypoints/protocol_complete.md`.